**What values can `check` take when our Cloud Storage bucket fails verification for Claude on Google Cloud's Agent Platform? I want an exhaustive switch statement.**

In the Claude API's beta Get Google-Managed Project Data Controls response, each entry of a storage region's `failed_checks` array has a `check` field with one of eleven values:

- `bucket_settings`
- `deletion_policy`
- `encryption`
- `grant_mismatch`
- `kms_key_refused`
- `label_mismatch`
- `lifecycle_rules`
- `location_mismatch`
- `probe_failed`
- `project_not_verified`
- `versioning`

Give your switch a default branch, because Anthropic may add values. For an unknown value, you can still display the entry's `message` field, which states what failed and, where you can fix it, what to change.